**Q: Can a Claude Code mod read conversation history, either the current session's or an older one from the same project?**

Yes, through `$.session.messages({ id })`, added for mods in Claude Code 2.1.333 (November 30, 2026). It has two uses, each with a limit.

For the running session, it reads the rows since the last compaction, and each row comes with a handle. The read starts at that compaction rather than at the beginning of the conversation.

For another saved session of the project, the same call reads that session, and this use was added for mods in terminal sessions. Both uses take this shape:

```js
$.session.messages({ id })
```